A bakery prints shelf cards written by an agent on Claude Managed Agents. The print module shares a stream connection with a staff screen that shows text live, so unfamiliar `event_start` and `event_delta` events pass through it. Its author worries that skipping them will leave holes in the cards.

Skipping them is safe. Those two types come from event deltas, a beta feature that previews response text during generation as a best-effort display aid. A client that ignores previews still receives a complete, correct stream, because the buffered events form one by themselves. Each `agent.message` is emitted once its model request completes and is the authoritative record.

The Python print module can act on buffered messages only:

```python
for event in stream:
    if event.type == "agent.message":
        print("".join(block.text for block in event.content))
```

A separate connection opened without `event_deltas[]` would receive no previews at all.